**Q: Which products can I spend my Claude subscription's included API credits on, and which are off limits?**

The API credits that come with Claude Max, Ultra, and Team plans pay for four things on Claude Platform:

- the Claude API
- Claude Managed Agents
- the Claude Agent SDK
- the playground in the Claude Console

Claude Code is not on that list, and neither is extra usage in the Claude apps, so the credits can't pay for either one. They also can't be used on any cloud platform. An agent that you build with the Claude Agent SDK is covered, while a Claude Code session is not.